The identity request in `ask-caisey.md`, a file of the Claude for Financial Advisors plugin, is the closing sentence of an opening question to CAISey, the assistant of CAIS. It has a separate form for accounts. When the subject is an account rather than a household, Claude ends the question with: "Please name the household and the account you are answering about, and if more than one account matches, list them instead of answering."